**Simplest curl for connector usage?**

A bare GET with two headers is enough for the Claude API's Get Connector Usage endpoint:

```bash
curl https://api.anthropic.com/v1/organizations/analytics/connectors \
    -H 'anthropic-version: 2026-10-21' \
    -H "Authorization: Bearer $ANTHROPIC_API_KEY"
```

The API key travels in the `Authorization` header as a Bearer token, read here from the `ANTHROPIC_API_KEY` environment variable. The `anthropic-version` header carries the version `2026-10-21`. Two conditions must hold for the call to work: the organization is on a Claude Enterprise plan, and the key has the `read:analytics` scope. A 200 response returns connector usage metrics sorted by connector name in `data`, together with a `next_page` cursor that is null when no more results remain.